**Q: I'm reading through the Claude for Manufacturing plugin on GitHub. Is there one common rule for how its skills report numbers, or does each skill handle that its own way?**

There is one common rule. In Anthropic's claude-plugins-official repository, the Claude for Manufacturing plugin has a shared file, `shared/computed-figures.md`, titled "Computed figures — a number is printed, never retyped." It opens by stating its scope: "Shared across the plugin. Every skill that reports a number follows this." The plugin's skills cover plant work such as quoting make-to-order jobs, writing nonconformances and 8Ds, diagnosing breakdowns and reporting the morning numbers, and any of them that reports a figure is told to follow this file. The plugin is a reference implementation that is not actively maintained or monitored.